**Q: RTMS meeting scopes for a Zoom General App?**

Four of them, as listed by the `zoom-rtms` skill in the partner-built Zoom plugin for Realtime Media Streams (RTMS), Zoom's live media service:

- `meeting:read:meeting_audio`
- `meeting:read:meeting_video`
- `meeting:read:meeting_transcript`
- `meeting:read:meeting_chat`

They cover a meeting's audio, video, transcript and chat respectively. To add them, open your General App at marketplace.zoom.us, go to Scopes -> Add Scopes, and search for "rtms". Webinars have a separate set of scopes beginning with `webinar:read:`, which the skill lists only for apps that use webinars.